**Q: I'm about to ship my first remote MCP server, and I assumed my users would need to download or install something. Is that how it works?**

No. According to the remote HTTP scaffold reference in the `build-mcp-server` skill, part of Anthropic's `mcp-server-dev` plugin, users of a deployed remote streamable-HTTP MCP (Model Context Protocol) server add its URL directly, with no install step. The way they add it depends on the surface. Claude Code users run `claude mcp add --transport http <name> <url>`, while Claude Desktop and Claude.ai users go to Settings → Connectors → Add custom connector. Installation belongs to a different path in the same plugin: the `build-mcpb` skill packages a local stdio server with its runtime, for servers that must touch the user's local machine.